Every time a freelance grant writer opens a new conversation with Claude, he types the same preamble: how he likes proposals structured, the steps he follows from outline to final draft, and what he knows about the funders in his field. He is tired of repeating it. Anthropic's "The Complete Guide to Building Skills for Claude" describes the remedy as a skill, a set of instructions packaged as a simple folder. According to the guide, skills let a user teach Claude once and benefit every time, instead of re-explaining preferences, processes and domain expertise in every conversation. His three kinds of preamble match those three: the structure he likes is a preference, his drafting steps are a process, and his knowledge of funders is domain expertise. He would write them into a skill once.